**Q: My parser crashed on `claude_data_certified_queries_plugin_id` because I assumed all org setting updates in Claude's Compliance API were true/false. What type is it?**

Its values are strings or null. This entry, found in the `updates` array of a `ClaudeOrganizationSettingsUpdated` activity from `GET /v1/compliance/activities`, records that the plugin holding the organization's Claude Data certified queries (queries that members mark as trusted for Claude to reuse) was chosen, changed or cleared. `current_value` is the tagged ID of the plugin chosen right after the change, and `previous_value` is the tagged ID right before it.

Null reads differently in the two fields. In `current_value` it means that the choice was cleared. In `previous_value` it is ambiguous: either no plugin had been chosen, or its ID had not been recorded.